A K-12 AI platform that adjusts to each student's age and learning needs and keeps to strict safety standards came out of a UK school. Caterham School's Director of Digital Transformation, Adam Webster, was its architect, and the school's subsidiary EdTech company, Sphinx AI, did the building. The product, designed specifically for K-12 settings and powered by Claude, is called RileyBot.